`client.beta.sessions.events` is where the Python SDK groups the methods for session events in Claude Managed Agents (beta). Each method takes the session ID as its first argument. `stream` opens a live stream and is used as a context manager, `send` accepts a list of events in its `events` argument, and `list` returns the session's event history.

```python
with client.beta.sessions.events.stream(session.id) as stream:
    client.beta.sessions.events.send(
        session.id,
        events=[
            {
                "type": "user.message",
                "content": [{"type": "text", "text": "Summarize the repo README"}],
            },
        ],
    )

history = client.beta.sessions.events.list(session.id)
```